**Remembering across restarts in the guided demo**

The demo agent in the Agent SDK Workshop (`anthropics/agent-sdk-workshop`) begins with no state at stage 0. Retaining information after a restart is the final capability it unlocks, and two pieces make it work: `hooks` from the Python Claude Agent SDK and a persistence tool. A participant enables both with one `config.py` switch named `ENABLE_MEMORY`, which defines stage 3 of the guided demo.